Skipping your own eligibility check is correct under one condition when you work with Claude API user profiles. Anthropic must have told you that your end customers, meaning those who use Claude through your product or platform, apply to Anthropic themselves. When you have been told that, the customers' applications for zero data retention (ZDR) go to Anthropic, and you are not the one who checks them.